The Zoom Cobrowse SDK loads on the customer's website from a CDN. The Zoom plugin's get-started guide places this module script in the page's `<head>`; it defines a `ZoomCobrowseSDK` global with a stub `init` and loads version 2.13.2:

```html
<script type="module">
  const ZOOM_SDK_KEY = 'YOUR_SDK_KEY';
  
  (function (r, a, b, f, c, d) {
    r[f] = r[f] || {
      init: function () {
        r.ZoomCobrowseSDKInitArgs = arguments;
      },
    };
    var fragment = a.createDocumentFragment();
    function loadJs(url) {
      c = a.createElement(b);
      d = a.getElementsByTagName(b)[0];
      c.async = false;
      c.src = url;
      fragment.appendChild(c);
    }
    loadJs(
      `https://us01-zcb.zoom.us/static/resource/sdk/${ZOOM_SDK_KEY}/js/2.13.2`
    );
    d.parentNode.insertBefore(fragment, d);
  })(window, document, 'script', 'ZoomCobrowseSDK');
</script>
```